A signing key in self-hosted Claude Managed Agents signs workload authorization grants (beta), the short-lived JWTs that identify agents, and whoever holds it can sign as any agent. During a rollback, the old release's files can bring back an earlier signing key, along with access that you had removed. Repeat those changes in the old release's files, and finish doing so before you start that release.